A support ticket classifier on Claude Opus 5.6 moved to Amazon Bedrock. Since then, some requests return a 400, and the team has spent a day hunting for a malformed parameter that doesn't exist.

The classifier uses structured outputs, which hold Claude's output to a JSON schema. On Claude Opus 5.6 and Claude Sonnet 5.6, output that never matches the schema normally yields a 200 with `stop_reason: "schema_enforcement_failed"`. On Amazon Bedrock the same failure arrives as a 400 instead, or as an `error` event on a stream. On a message thread, a stream that has already sent part of the tool call also ends with that `error` event.

In these cases the request itself is valid. The team should discard the output and handle the error as it would the stop reason: run no tool calls from it, and send the request again.